Part 1 of the Claude for Manufacturing onboarding time interview covers per-source clocks. It directs Claude to ask about each data source separately, meaning each one in the export folder and each live connector, instead of asking once for the plant. The questions are to be concrete, because systems record time differently and a plant person will not have thought about it. There are two: what timezone the system's timestamps are in, and whether a timestamp carries its zone or is bare. Both answers are recorded per data source.